Read-only plugin folders load in Claude Code 2.1.325 because unpacking no longer happens in `.mcpb-cache` inside the plugin's own folder. The release moved it under the plugins directory. There is one side effect: anything of this kind fetched by URL is downloaded one more time. The files concerned are plugin MCP bundles, which have the extensions `.mcpb` and `.dxt`.